**Borderline alert. How does the On-Call Kit's paging log record it?**

It goes in the Ambiguity field. Every entry in the paging log of Anthropic's On-Call Kit (anthropics/oncall-kit), which Claude appends on each page or no-page decision, carries this field with one of two contents:

```
- Ambiguity: {{none / "borderline — resolved toward paging per the
  tier-ambiguity rule, because …"}}
```

A clear-cut case gets "none". For a close call, the entry notes that the case was borderline, states that it was resolved toward paging under the kit's tier-ambiguity rule, and gives the reason after "because". The log thus shows both that a call was close and why it went toward a page.